# Questions and answers: rerun the Claude Code installer, or change something first?

**The Windows install script said `Failed to get manifest`, and the underlying error isn't a locked file or a TLS problem. What now?**
Run the install command again. `Failed to download binary` gets the same treatment under those conditions. `Failed to get latest version` is different: run a network connectivity check and fix whatever it reveals before reinstalling. If the same specific error returns, report the problem.

**I got `Failed to fetch version from downloads.claude.ai`. Is that my network?**
The last part of the message tells you. Treat a certificate error such as `unable to verify the first certificate` as a TLS or SSL connection problem. For any other reason, check network connectivity.

**The `curl` command that fetches `install.cmd` fails with `CRYPT_E_NO_REVOCATION_CHECK`. Do I change the command?**
Yes, and the same applies to `CRYPT_E_REVOCATION_OFFLINE`. Both concern the lookup that checks whether a certificate was revoked. Rerun from a Command Prompt with one extra flag:

```batch
curl --ssl-revoke-best-effort -fsSL https://claude.ai/install.cmd -o install.cmd && install.cmd && del install.cmd
```

You don't need to pass the flag any further, because the script automatically retries its own downloads with best-effort revocation checking when they meet these errors.

**What does `(attempt 3/3: aborted)` mean in `The connection dropped while downloading the update`?**
It names the attempt that failed and the network error behind it. The link to the download server closed while `claude install` or `claude update` was fetching the Claude Code binary, and retrying didn't recover it. `claude update` puts `Failed to install native update` ahead of this message. Running `claude update` again is the first step.